The `Batches` namespace, written in full as `Anthropic.Models.Messages.Batches`, is nested under the non-beta messages namespace of the Anthropic C# SDK for the Claude API. It holds the Batch API types. General request and response types such as `MessageCreateParams` and `Model` remain in the parent namespace, `Anthropic.Models.Messages`, which has a separate `using` line.

```csharp
using Anthropic.Models.Messages;         // MessageCreateParams, Model
using Anthropic.Models.Messages.Batches; // Batch API types
```